The CLAUDE.md file of Anthropic's launch-your-agent repository describes its Claude Code skill, which builds agents on Claude Managed Agents, as general-purpose and "not a workshop". The skill carries no clock or "hour" framing and has no "recurring task" requirement. Its spine is an iterative lens: scope a v0 (a first version of the agent), launch and grade it, then layer upgrades as v1 and v2 through NEXT-DIRECTIONS, the file where deferred work is written down.